**Our managed settings have `allowUnsandboxedCommands: false`. I assume that means any mod Claude writes in Claude Code still asks before it turns on?**

That assumption doesn't hold for auto and bypass modes. Claude Code 2.1.321 changed mods that Claude writes so that, in those two modes, they turn on without asking. This is true even when managed settings include `allowUnsandboxedCommands: false` or `allowManagedDomainsOnly`, so neither setting brings the question back. The `dontAsk` mode goes the other way: from 2.1.321, mods that Claude writes do not load in it.